**Telling Claude's pull request findings apart**

A bug that needs fixing ahead of the merge carries the red marker 🔴 and the label Normal. Something minor that deserves a fix but needn't hold up the merge gets the yellow 🟡 and is called a Nit. When the bug was already in the codebase and the pull request didn't introduce it, the marker is purple 🟣 and the label is Pre-existing. These are the three severity levels that Code Review for Claude Code applies to GitHub pull request findings on Team and Enterprise plans without zero data retention.